**Briefing: Fragua Data USA in the Claude marketplace**

Fragua Data USA is a plugin listed in the Claude marketplace. Its subject is the U.S. real estate market, and its data comes from Fragua by Atlas Real Estate Analytics. The listing summarizes the plugin in one line: "U.S. real estate market data from Fragua by Atlas Real Estate Analytics."

The plugin includes two components, and their names are close enough to the plugin's own name that the exact spellings are worth keeping apart.

| Name | What it is | Role |
|---|---|---|
| Fragua Data USA | The plugin | Provides U.S. real estate market data and contains the two components below |
| Fragua Data Usa | The connector | Connects to apiv2.atlas-reanalytics.com |
| fragua-data-usa | The skill | Answers questions about U.S. real estate markets and demographics |

The two components work together. The connector is the part that links to an outside address, in this case apiv2.atlas-reanalytics.com. The skill is the part that handles a user's questions, and it does so by using the Fragua Data USA connector.

A description attached to the skill states when it should be used. Among the topics it names are home prices, price per square foot, supply, listings and comparables. Demographics also falls within the skill's stated purpose, alongside real estate markets, so its scope covers more than prices alone. The geographic scope given for the plugin is the United States.